**Q: I've used AI tools at my accounting practice for a while, but I still go back and forth on whether a given job should involve AI at all. Does the AI Fluency framework speak to that decision?**

It does, through the Delegation-Diligence loop. In the 4D Framework taught in Claude Academy's "AI Fluency for small businesses" course, Delegation and Diligence are two of the four competencies, along with Description and Discernment. Paired as a loop, Delegation and Diligence guide responsible choices about when to use AI and how to use it. That matches your question about whether a job should involve AI. The framework's other pairing, the Description-Discernment loop, deals with a different matter: raising the quality of the outputs.